**Could somebody show the actual requests for getting past the first batch of Claude Code Analytics API results? I have an Admin API key and one response so far.**

Look at `has_more` in that response. When it is `true`, copy the `next_page` string, an opaque cursor token, and send it as the `page` query parameter on another call:

```bash
curl "https://api.anthropic.com/v1/organizations/usage_report/claude_code?\
starting_at=2025-09-08&\
page=page_MjAyNS0wNS0xNFQwMDowMDowMFo=" \
  -H "anthropic-version: 2026-10-21" \
  -H "x-api-key: $ANTHROPIC_ADMIN_KEY"
```

Check `has_more` again in each new response and repeat with that response's `next_page` value. You have every record once `has_more` comes back `false`. A result that fits on one page, for example, ends like this:

```json
{ "has_more": false, "next_page": null }
```

Take the token from the previous response instead of building one yourself.